In a container-per-session setup on a Claude Managed Agents self-hosted environment, an orchestrator polls Anthropic's work queue and starts a fresh container for each work item. If the container is responsible for the stop call, the orchestrator's poller should not also post a stop signal after its iterator exits. The setting that controls this signal is `auto_stop`. Turn it off with `auto_stop=False` in Python's `client.beta.environments.work.poller()`, `autoStop: false` on TypeScript's `WorkPoller`, or `AutoStop: param.NewOpt(false)` in Go's `environments.WorkPollerOptions`.